**Which platforms have server-side fallback? Is it just Anthropic's own API?**

There are two, and the feature is in beta on both: the Claude API, and Claude Models on Google Cloud (Anthropic managed). Server-side fallback lets the Messages API retry a refused request on another Claude model within the same call. Each request needs the `server-side-fallback-2026-07-01` beta. Pay attention to the qualifier on the Google Cloud entry, which names the Anthropic-managed offering. When you run Claude on a platform other than these two, use client-side fallback instead, in which the SDK retries the refused request. The model matters as well as the platform: it must be one that server-side fallback supports, such as `claude-opus-5-6` or `claude-sonnet-5-6`.